**Q: My marketplace plugin comes from a command that prints a folder path. Does Claude Code copy that folder or just use it where it is?**

That's your choice, and the `mode` field on the `command` plugin source makes it. A `command` source is a plugin entry in a Claude Code `marketplace.json` whose shell command prints the absolute path of a plugin directory. With `"mode": "copy"`, Claude Code copies the printed directory. With `"mode": "link"`, it uses the directory in place. Leaving `mode` out gives you `copy`, the default.

```json
{
  "name": "formatter",
  "source": {
    "source": "command",
    "command": "my-tool claude-plugin-path",
    "mode": "link"
  }
}
```

Link mode isn't available everywhere: Claude Code refuses to install a link-mode plugin on Windows, so declare `"mode": "copy"` there.